**Q: We reach Claude through a cloud platform that needs signed requests. If PHP middleware alters a header or the body, won't that break the signature?**

It won't, because signing comes after your change. The Anthropic PHP SDK does its authentication work inside the innermost `$next` of the middleware chain, where `$next` is the closure that runs the remaining middleware and sends the request. That is where it refreshes access tokens and where it signs or authorizes requests bound for cloud platforms.

Two things follow. The signature covers the request as your middleware left it. And if your middleware invokes `$next` more than once, for a custom retry say, the request is signed afresh on every invocation.